Each kind of code has a fixed home in an MCP (Model Context Protocol) server that follows Anthropic's mcp-builder Node/TypeScript guide, written for existing v1 SDK projects. `McpServer` initialization belongs in `index.ts`, the main entry point. Type definitions and interfaces go in `types.ts`, and shared constants such as API_URL and CHARACTER_LIMIT go in `constants.ts`. Tool implementations are split one file per domain under `tools/`, API clients and shared utilities live in `services/`, and Zod validation schemas live in `schemas/`. All six are inside the project's `src/` directory.